**Fetching a single local session in the Claude Compliance API**

When the goal is one particular local session instead of a list of them, the Claude Compliance API provides a dedicated read call. The caller puts the session's identifier into the URL path as `local_session_id` and sends a GET request, and that one session is retrieved. The operation is titled "Retrieve a local session," and its route is:

```
GET /v1/compliance/apps/sessions/local/{local_session_id}
```